Moving a booking with a business in Rio by phoning in Portuguese, ringing a Tokyo camera shop at opening time to check whether a lens is in stock, trying three restaurants for a Friday table for six, and learning who called during a flight and what they needed: these are the uses illustrated by the sample requests on one Claude marketplace page. Three involve outgoing calls and one looks back at incoming ones. They come from the listing for the Popcorn plugin.